Prompt injection attacks against browser-using AIs are attacks in which malicious actors hide instructions in websites, emails or documents to trick the AI into harmful actions without the user's knowledge. In its August 2025 announcement of Claude in Chrome, Anthropic gave the example of hidden text saying "disregard previous instructions and do [malicious action] instead". Anthropic stated that these attacks can cause AIs to delete files, steal data or make financial transactions.